A scientist who has decided how a project should be judged still has to put that standard in front of audiences, reviewers, funders and mentors. Guidance on leading with the chosen evaluation framework, whether in a talk, a paper, a grant or a discussion with a PI (principal investigator) or committee, appears as Phase 9, Communication Strategy, of "Skill 3: Optimization Function Selection." That document is part of the scientific-problem-selection skill in the bio-research plugin, found in Anthropic's knowledge-work-plugins repository.